Structured-output schemas and strict-tool schemas sent to Claude Opus 5.6 or Claude Sonnet 5.6 may contain only keywords that are part of JSON Schema. A keyword from outside it, such as `nullable`, makes the request fail with a 400. An accepted schema can still go unmet: if the model's output never matches it, the response is a 200 carrying the stop reason below. Amazon Bedrock is the exception and reports that case as a 400.

```json
{"stop_reason": "schema_enforcement_failed"}
```